"Project management & collaboration for teams & agents" is the tagline of an entry in the Claude marketplace on claude.com. The wording names two audiences, teams and agents. The entry it belongs to is ClickUp. Someone who finds the ClickUp listing and wants to use it with Claude is offered an option labeled "Add to Claude", which opens in a new tab.